# Worked example: planning parallel and automated work in Claude Code cloud sessions

Priya is a developer on a Team plan. Her company keeps its code on a self-hosted GitHub Enterprise Server instance, and she needs to make a similar change in four repositories. She also wants a recurring weekly cleanup. She plans to use cloud sessions, which are Claude Code sessions that run on cloud infrastructure.

**Step 1: confirm the git host.** Cloud sessions support self-hosted GitHub Enterprise Server instances for Team and Enterprise plans, so her plan qualifies.

**Step 2: pick a way to manage the four changes.** She could start four sessions by hand, but she opens a project instead. In a Claude Code project she holds one conversation, while Claude coordinates the parallel cloud sessions across her repositories and reports the results back.

**Step 3: estimate the usage.** Parallel tasks consume rate limits proportionately, so four comparable tasks running together draw on her limits at about four times the pace of one.

**Step 4: account for her other work.** Priya also chats with Claude and runs Claude Code in her terminal during the day. Cloud sessions have no allowance of their own. They share rate limits with all other Claude and Claude Code usage in her account, so heavy parallel work leaves less room for those other activities. There is no separate charge for the cloud VM.

**Step 5: automate the cleanup.** She sets up a cloud scheduled task. Such tasks can fire on a schedule, through an API call, or in response to GitHub events, and she chooses a schedule. Each run is itself a cloud session, so she includes it in her usage estimate.